The `inject` method of OpenTelemetry's `TraceContextTextMapPropagator` writes the active span's trace context into a dictionary of headers. A Python program that calls the Claude API without the Anthropic SDK uses it so that API spans join its trace, for instance when it creates a Managed Agents session or sends a user message. Build the headers, inject, then POST:

```python
import os
import httpx2
from opentelemetry.trace.propagation.tracecontext import TraceContextTextMapPropagator

headers = {
    "x-api-key": os.environ["ANTHROPIC_API_KEY"],
    "anthropic-version": "2026-10-21",
    "anthropic-beta": "managed-agents-2026-04-01",
    "content-type": "application/json",
}
TraceContextTextMapPropagator().inject(headers)

httpx2.post(
    f"https://api.anthropic.com/v1/sessions/{os.environ['SESSION_ID']}/events",
    headers=headers,
    json={
        "events": [
            {
                "type": "user.message",
                "content": [{"type": "text", "text": "Summarize the open issues"}],
            },
        ],
    },
)
```